# Help desk log: tickets after the Claude Desktop v20.24353.0 update

These sample tickets come from a third-party (3P) deployment of Claude Desktop that moved to v20.24353.0 (2027-01-05). Each reply draws on a change in that release.

**"The notes I kept in a plugin's folder on my Mac are gone."**
Check `~/Library/Caches/claude-hostloop-plugins`. The release changed Mac copies of plugins that were last used before January 15 to stay in that directory until March 15. The missing files may be inside the old copy.

**"Claude no longer starts subagents in my tasks."**
That is expected. In tasks other than scheduled ones, the release had Claude start subagents only when the user asks for them. They also moved to the background, which lets Claude answer messages while they work. If you maintain a `PostToolUse` hook on the Agent tool, in those tasks it receives the subagent's start and not its report.

**"My scheduled task did not start after I launched the app."**
See whether the device sets both a bootstrap URL and its own inference connection. For such devices, once the organization's server has named a different connection, neither sessions nor scheduled tasks can start after a launch until the server supplies a valid one. The administrator must keep that server reachable.

**"Please rename our connector, but I don't want to sign in again."**
The administrator should change `displayName` on the connector's `managedMcpServers` entry. The field was added in this release for renaming. Changing it instead of `name` preserves users' choices, sign-ins and scheduled tasks.